`~/.claude.json` is a global-only Claude Code file that holds app state, account details, UI toggles, and personal Model Context Protocol (MCP) servers. It is not committed to git. If the file is missing, Claude Code creates it when you start a session or run a subcommand, for example:

```
claude auth status
```

Running Claude Code with `--version` or `--help` does not create it.